**I'm new to this. How does the TRES transaction diagram show the gas fee?**

Gas is the fee paid to the network, and the tres-tx-story skill in the TRES Finance plugin gives it its own arrow. The arrow is always vertical and points down from the bottom of the left wallet circle. It starts 2px below the circle's edge and is 55px long. With `node_centre_y` as the circle's vertical centre and 46 as its radius:

```
x1 = x2 = 90
y1 = node_centre_y + 46 + 2
y2 = y1 + 55
```

The gas label sits to the right of the line, at `x=98, y=(y1+y2)/2, text-anchor="start"`. Under the arrow tip, a small pill reading "network fee" is centred at x=90.